Claude Opus 5.6 token pricing is below that of Claude Opus 4.6, Claude Opus 4.5 and Claude Opus 4.1, but token counts don't necessarily stay the same. Identical text can take more tokens on Claude Opus 5.6 than it did on those three models. A cost estimate that multiplies the old token counts by the new prices can therefore come out too low.